**I told our Windows users to just quit and reopen Claude Desktop after we installed the new version, since a restart always picks up an update. Some are still on the old one. Why?**

On Windows, a plain restart isn't reliable here. When a newer Claude Desktop version is installed while the app is open, quitting and reopening it without clicking **Relaunch to update** can start the earlier version again.

There are two ways to move people over in a third-party (3P) deployment. They can click **Relaunch to update** in the sidebar, which shows for `.msix` installs when `disableAutoUpdates` is set, and open the app again if it stays closed. They can also sign out of Windows and back in, which moves them to the newer version.